**Load-testing a self-hosted Claude Managed Agents server. Is there a built-in ceiling on open connections that I'll run into?**

By default there is none. `server.max_connections` (`CMA_SERVER__MAX_CONNECTIONS`) starts at `0`, which means no limit. It applies to connections on `server.addr` (`CMA_SERVER__ADDR`), the listen address, which defaults to `127.0.0.1:8400`.

If you set a number, a connection that arrives at the limit waits until another one closes or its client gives up. Event streams, worker polls, and health probes all count toward the total. That last item matters on Kubernetes, where the kubelet restarts a pod whose probes wait too long. An example with a limit:

```yaml
server:
  addr: 0.0.0.0:8400
  max_connections: 500
```